The `SKILL.md` format is shared by two kinds of skill in Claude Managed Agents: custom skills uploaded through the Skills API, and repository skills found in a GitHub repository mounted on a session. A file placed in `.claude/skills/<skill-name>/` at the repository root is written the same way as one belonging to an uploaded custom skill. Loading from a repository needs a cloud sandbox, because self-hosted sandboxes lack support for `github_repository` resources.